Two separate complaints can arise about a deployed support chatbot that runs on Claude. The operations team may notice slow responses and API calls that were not needed. A customer may notice that after leaving the chat and coming back, the conversation no longer picks up where it stopped. The chatbot's HTTP service has a possible remedy for each. The first can be eased by caching, and the second is addressed by context retention.